The 12-hour shift check in the payroll-prep skill of Anthropic's Small Business plugin flags any single shift over 12 hours, and it fires on the first run with nothing on file. The skill's anomaly rules say every other hours check needs a baseline, a schedule or a stated policy to compare against, so on a first run they stay silent and a 19-hour shift would pass straight into a paycheck. This check needs none of those, so it catches the missed clock-out the others cannot yet see.